Claude Tag domain entries are host-level rules for Claude's network traffic, and they are added to a Claude Tag Bundle. Every entry names hosts and carries one of two actions: allow Claude's requests to those hosts, or block them. Their purpose is to control which services Claude can reach. Programmatic management goes through the Claude Tag API, which is in beta under the header `experimental-claude-tag-2026-10-21` and is available only to Claude Enterprise organizations.